A backend developer asks Claude for JSON, strips stray text with a regular expression, wraps `json.loads` in a try block and checks every field's type by hand. Structured outputs in the Anthropic Python SDK remove that scaffolding. He describes the shape as a Pydantic model and passes it to `client.messages.parse()`. The response is guaranteed to validate against the schema and arrives as a typed Python object, so regex parsing, JSON decode errors and defensive `isinstance` checks all go away. The Claude Cookbook knowledge graph guide uses this pattern:

```python
class Relation(BaseModel):
    source: str
    predicate: str
    target: str

response = client.messages.parse(
    model="claude-haiku-5-5",
    max_tokens=4096,
    messages=[{"role": "user", "content": prompt}],
    output_format=Relation,
)
relation = response.parsed_output
```